**Copy Any Design by WeInc: What It Reproduces and What It Leaves Behind**

Copy Any Design is a plugin made by WeInc and listed in the Claude marketplace. Its purpose is to take a website that a user likes and turn it into that user's own live website, built in the same design but carrying the user's name and words.

The plugin can start from several kinds of material. A user may share a link to any public page, or supply a screenshot or a mock-up, and WeInc rebuilds that design for the user's business. A design made in Claude Design can be brought in as well, by way of its shared link.

WeInc's listing spells out what "design" covers. The rebuilt site has the same sections, grid and spacing as the original. It also matches the type, the colours, the corners and the shadows, and it follows the original's phone layout. The name and words placed into that frame are the user's.

A boundary separates design from content. WeInc states that only the design is copied, and that the following are never taken from the other site:

- its words and photos
- its logos and names
- its sign-in or payment forms
- its tracking code

WeInc adds that every page is checked before it is saved. By the company's account, then, a site built from another business's page shares that page's layout and visual style, while the other business's text, pictures, branding, sign-in or payment forms and tracking code stay out of it.